**Q: How does a session get from Anthropic into an OpenShell sandbox on my host?**

Your host pulls it from a queue. In the OpenShell demo in anthropics/claude-quickstarts, a self-hosted environment for Claude Managed Agents is a work queue that your own machines claim sessions from. Two `ant` CLI commands do the work:

```sh
ant beta:worker poll   # on the host, against the self-hosted environment
ant beta:worker run    # the worker, inside the session's OpenShell sandbox
```

The poller has an `--on-work` script that runs for each session it claims. That script starts the worker, `ant beta:worker run`, inside the NVIDIA OpenShell sandbox that belongs to that session.